**6,670 versus 6,610 input tokens**

Claude Sonnet 5 carries roughly 60 more tokens of overhead than other supported models for the same browser setup: about 6,670 input tokens against about 6,610. Both numbers cover member tool definitions plus the tool use system prompt, and both round to about 6,600. They are the definition overhead of declaring `browser_toolset_20260801`, the browser use tool, with default members in a Messages API request, billed under standard tool use pricing.